One subtraction is enough to put a number on the benefit of a context editing configuration. Context editing is in beta on the Claude API (`context-management-2025-06-27`), and a `client.beta.messages.count_tokens` call in Python that includes `context_management` returns the prompt size both before and after clearing. If those sizes are 70,000 and 25,000 tokens, the configuration saves 45,000. The before figure is `context_management.original_input_tokens`, and the after figure is `input_tokens`.

```python
before = response.context_management.original_input_tokens
after = response.input_tokens
print(before - after)
```